Setting a field to `null` inside a `fallbacks` entry tells the Claude API, under beta `server-side-fallback-2026-07-01`, to bypass the request's value for that setting. The attempt then runs with the fallback model's default. An entry containing this line does so for thinking:

```json
"thinking": null
```

`max_tokens` is the exception, where `null` counts as not set. Watch client libraries that serialize unset fields as `null`, because they clear these settings on every entry. The SDK avoids this by leaving unset fields out.